**Q: My understanding is that Revnu is purely about winning new customers. So Claude can't delegate anything to it for the customers we already have, correct?**

Not correct. Through the Revnu connector in the Claude marketplace, Claude can delegate work on existing customers to Revnu, an AI growth agent: its listing names follow-ups, retention and upsell with them. The same listing includes blog and social media posts, Google and Meta ad campaigns, and product launches among the jobs Claude can hand over. Whatever is to be published, posted, launched or sent goes to the user's review queue, where the user approves each item in the Revnu app inside Claude.